**Q: The only button I see says "Apply HIPAA configuration". Will that get us the unified setup for Claude Code?**

It won't. On **Organization settings > Data and privacy** in a Claude Enterprise organization, a button that says only **Apply HIPAA configuration** tells you the unified HIPAA configuration isn't applied, and clicking it doesn't apply the unified one. Contact your Anthropic account team, or Anthropic Support if you don't have an account team. The same contacts help when the page is inconclusive. If you see no such button, no **Unified HIPAA configuration** row with a check mark, and no row ending in "HIPAA configuration" with an **Apply** button, ask them whether the unified configuration is applied.